A wedding planning app has fetched the weather that Claude asked for on behalf of a couple checking their garden venue. The developer now holds a plain string and is unsure where it belongs in the conversation or how Claude will know which request it answers.

In the Claude Messages API, output from a client tool (a function that the application runs) travels in a `tool_result` block inside a message with `"role": "user"`. In Python, with `tool_use` being the block in which Claude requested the call:

```python
weather = "15 degrees Celsius, partly cloudy"
message = {
    "role": "user",
    "content": [
        {"type": "tool_result", "tool_use_id": tool_use.id, "content": weather}
    ],
}
```

The `tool_use_id` field repeats the `id` of the `tool_use` block, which pairs the result with its call. The `content` field can be a simple string like the one above.